**Using AWS credentials to register an end customer**

An AWS access key ID, secret access key and session token, together with a region and a workspace ID, take the place of an Anthropic API key when registering an end customer through AWS. Curl signs the request with SigV4 using these options:

```bash
--aws-sigv4 "aws:amz:$AWS_REGION:aws-external-anthropic" \
--user "$AWS_ACCESS_KEY_ID:$AWS_SECRET_ACCESS_KEY" \
-H "x-amz-security-token: $AWS_SESSION_TOKEN" \
-H "anthropic-workspace-id: $ANTHROPIC_AWS_WORKSPACE_ID"
```

The last line adds the workspace header. These options authenticate Create User Profile (`POST /v1/user_profiles`) on Claude Platform on AWS.